**Which profile entries a newly connected system updates**

When a plant connects a system, its stored profile needs updating in three spots. One is the connector lines of the `## Plant context` block. Another is the system's own line under `### Systems`, which gives its name and a state of `live (supported)`, `live (custom)`, `file` or `none`. The third is the source clock table; source clocks are read by `root-cause-capa` and `daily-production-report`, which refuse to correlate across sources without them. This scope for a reconfigure is set by `config-profile.md`, the config profile contract of the Claude for Manufacturing plugin's onboarding skill.

```markdown
- **CAD:** SolidWorks - file
```